In a static site generator's writing agent, three kinds of clutter build up over a session: old tool outputs, whole page bodies that Claude passed as arguments to a save tool, and earlier thinking blocks. The developer wants to choose which of these get dropped.

Context editing on the Claude API prunes such content from the transcript. It is a beta, called through `client.beta.messages.*` with `context-management-2025-06-27`, and it offers two strategy types for `context_management.edits`:

- `clear_tool_uses_20250919` clears old tool results. With the optional `clear_tool_inputs: true`, it also clears the `tool_use` params, meaning the arguments Claude sent to the tool.
- `clear_thinking_20251015` clears thinking blocks.

The page bodies are tool arguments, so removing them takes `clear_tool_uses_20250919` with `clear_tool_inputs: true`. The thinking blocks call for `clear_thinking_20251015`.